`~/.claude/skills` is the directory in your home folder where personal Claude Code skills are stored. A skill is a folder of task instructions that Claude applies when a request matches it, and the ones kept here follow you across all of your projects. The location suits individual preferences: your commit message style, your documentation format, or the way you like code explained.